During a traffic spike, a flashcard generator's attempt to pick up a half-finished deck returns a 529 with the code `resumption_token_check_unavailable`. The developer's first instinct is to drop the token and begin anew.

That isn't needed. With Resumable Messages (Claude Platform beta, header `resumption-2026-10-08`), a resuming request is resent with the same resumption token after a 429, any 5xx error including this 529, a stream `error` event, or a response that never shows up.

Retries have costs. The API bills every retry it serves, each one produces new output, and server tools may run again. If a stream failed partway, the app clears that stream's new output from the screen. A 400 with a `resumption_` code, or a `thread_` code, has its own fix.